A value such as `2026-10-21` appears on Claude Compliance API calls because each request has to state an available API version. The Compliance API, which gives programmatic access to an organization's Claude activity, expects that version on every endpoint, with no exceptions. In cURL you add it as one more header next to your credential:

```bash
-H "anthropic-version: 2026-10-21"
```

The header that carries the version is `anthropic-version`.